A credential stored in one Claude Code settings file's `source.headers` can't be joined to a plugin marketplace URL controlled by a different settings file. The reason is whole-entry replacement: when two files define a marketplace under one name, the higher-precedence file's definition wins completely and no field carries over from the other. Versions earlier than v2.1.228 combined the definitions one field at a time, so unset fields, `headers` among them, could be inherited. The rule applies to entries in `extraKnownMarketplaces`, the key that registers marketplaces.